# Review: a draft bug report for a Claude Code memory problem

A developer ran `/heapdump`, the Claude Code command that captures memory data, and drafted this issue:

```text
Title: Memory stays high after /compact and restart
Captured with: /heapdump --with-text
Attachments:
  <session-id>.heapsnapshot
  <session-id>-diagnostics.json
```

**Blocking: remove `<session-id>.heapsnapshot`.** This file is the JavaScript heap snapshot, and it must not be shared or attached to a public issue. Even a default snapshot includes names from your data, such as file names. This one was captured with `--with-text`, so it also holds your full conversation and credentials. The same would be true without the flag on any Claude Code version earlier than v2.1.359.

**Note: what `--with-text` is for.** Starting with v2.1.359, the snapshot leaves out message text. The flag puts it back so that you can see which text is using the memory. To use it, make sure that Remote Control is off and run it in a terminal session.

**Approved: `<session-id>-diagnostics.json`.** This memory breakdown is the one file to attach. It carries the statistics behind the summary that `/heapdump` prints, and it has no conversation content or credentials.

**Picking the file.** Both files share the session ID and land in the same place, which is `~/Desktop`, or the home directory when that folder doesn't exist. Check the ending of the name before you upload.

Revised draft, to be opened at https://github.com/anthropics/claude-code/issues:

```text
Title: Memory stays high after /compact and restart
Attachments:
  <session-id>-diagnostics.json
```